**Asking Claude for a revision**

Imagine that a draft from Claude opens with two paragraphs you don't need and ends without pointing toward any action. You could reply with "Make it shorter," which is fine but leaves unstated what should go. A better reply is "Cut the first two paragraphs and make the conclusion more action-oriented." The second wording illustrates the practice of giving specific feedback, which works better with Claude than vague feedback does.